# The AI review and the static pin check compared

The scan-plugins GitHub Action (anthropics/claude-plugins-community) examines external plugin marketplace entries in two independent ways.

| | AI review | Static pin check |
|---|---|---|
| Method | Policy prompt and files sent to Claude with no tools | Deterministic classification |
| Anthropic auth | Needed | Not needed; runs when auth is absent |
| Input | All the plugin's files | MCP servers in `.mcp.json` and `plugin.json` `mcpServers` |
| Code | `scripts/review.py` | `lib/pin-check.sh`, golden vectors in `test-pin-check.sh` |

**Containment.** In the review, the model is given only the request. Having no tools, it cannot read the runner, run anything or reach the network. The pin check limits itself in another way: it checks each entry out with symlinks as plain files and no LFS smudge, so it reads only file content of the pinned commit.

**Content handling.** The review uses a single request when the plugin has at most 1.5 MB of text. It shows zip archives of at most 4 KB as hex, and it lists images, fonts and documents without their content. The pin check neither follows nor fetches a `.mcp.json`, `plugin.json` or `.claude-plugin` folder committed as a symlink, or a manifest stored through git LFS. Such an entry receives a `pin-state not assessed` warning and `assessed: false` in the `pin-scanned` output. That does not fail the job even under `fail-on-unpinned-autoexec: true`, so blocking it means gating on `assessed`.

**Scope.** Package invocations inside `skills/`, `commands/` or `agents/` markdown are deliberately outside the pin check. They run agent-invoked and permission-gated, which is a different trust shape from an auto-launch at session start.